An intern had produced a dozen plain line charts, each stretched across its own page, and wondered why his mentor called the draft thin. The chart guidelines in the initiating-coverage report template from Anthropic's `anthropics/financial-services` repository explain the gap. They ask for high information density, meaning chart space is used efficiently, and for a mix of chart types to keep visual interest. Annotations should highlight the key insights. Sparklines, tiny charts set inside table cells, belong in tables where appropriate. The guidelines also say charts are "Embedded in text - never standalone pages". The intern shrank the charts, moved each into the paragraph that discussed it, swapped some lines for other chart types, and annotated the turning points.